`bash` in Claude Managed Agents (beta) runs any command, including requests to hosts the environment allows, and a domain list on `web_fetch` has no effect on it. If you set `allowed_domains` on `web_fetch` to `help.example.com`, that restricts `web_fetch` and leaves `bash` where it was. Limit the environment's network as well: the recommended `networking.type` is `limited`, with only the hosts the agent needs.